**The `compact-2026-09-04` header and its platforms**

`compact-2026-09-04` is the beta header behind compaction with preserved thinking, where the API summarizes older messages and the thinking in turns kept after the summary can stay valid. The feature's status is beta on each of five platforms:

* Claude API
* Amazon Bedrock
* Claude Platform on AWS
* Claude Models on Google Cloud (Google managed)
* Microsoft Foundry

It applies to supported models only, among them `claude-opus-5-5` and `claude-sonnet-5-6`.